**Q: I assumed that omitting `model` on a subagent is the same as `'inherit'`. Is that right in the TypeScript Agent SDK?**

No, they are two separate behaviors. On an `AgentDefinition`, the type that configures a subagent, `model: 'inherit'` runs the agent on the model of whichever agent spawned it. Leaving `model` out hands the choice to Claude Code, which picks according to the subagent model order. If you want the spawning agent's model, write `'inherit'` explicitly.

The field works as an override and takes either a full model ID or an alias such as `'fable'`, `'opus'`, `'sonnet'`, `'haiku'` or `'inherit'`:

```typescript
const triager = {
  description: "Use this agent to label incoming issues",
  prompt: "You label issues by area.",
  model: "haiku"
};
```